**I figured that since it has LegalZoom's name on it, the contract analysis from the LegalZoom plugin for Claude counts as legal advice. Have I got that right?**

No. The plugin's listing in the Claude marketplace says that all AI-generated analysis comes with clear disclaimers that it does not constitute legal advice. The listing also says that all of this analysis includes confidence scores. For professional expertise, the LegalZoom plugin offers a separate step: its attorney-assist skill lets you schedule a consultation with a licensed attorney about issues that the review flagged, provided that you hold a LegalZoom Business Attorney Plan.